"1: yes, 2: see #channel, 3: no because backwards compat" is an example of the shorthand a user may send in reply to a numbered list of questions from Claude. Linking more docs, naming channels to read or simply continuing to dump information are accepted too. The list holds 5-10 clarifying questions, drawn from gaps that remain after the user's first unorganized dump of context. This step appears in the Context Gathering stage of the doc-coauthoring skill in Anthropic's anthropics/skills GitHub repository.